`bedrock`, as the value of `platform`, targets Claude Managed Agents on Amazon Bedrock from the Anthropic Terraform provider (beta). The block also takes `aws_region` and `aws_account_id` (from declared variables below) and has no `organization_id`:

```hcl
provider "anthropic" {
  platform       = "bedrock"
  aws_region     = var.aws_region
  aws_account_id = var.aws_account_id
}
```

Only the provider's Amazon Bedrock types may be used. Run Terraform under an IAM role, never an IAM user, and unset `AWS_BEARER_TOKEN_BEDROCK` first, since the provider stops when it is set.